**Turning unfamiliar billing units into dollars**

The founder of a podcast show-notes service has been waiting for an invoice from Anthropic that never arrives, and sees Claude usage expressed in units rather than dollars.

The service runs on Claude Models on Google Cloud (Anthropic managed), which is the Claude API operated by Anthropic and reached through a Google Cloud project. This offering bills through Google Cloud Marketplace. Anthropic meters the usage and reports it to Google Cloud in Claude Consumption Units, and one Claude Consumption Unit is $0.01 USD. Dividing by 100 gives dollars: 12,500 units is $125.

The charges show up on the Google Cloud bill. Anthropic doesn't send a separate invoice, so the founder has no second bill to wait for. Usage and cost data are also visible on the **Usage** and **Cost** pages in the Claude Console.